An application sometimes needs to learn what a model can do and what its limits are from code, without a person looking the values up. For Claude Haiku 5.5, identified on the Claude API as `claude-haiku-5-5`, both limits and capabilities can be queried this way. The tool for that lookup on Claude Platform is the Models API.